A billed Code Review that follows a push from Claude Code's PR Steward can be normal even when skipping is turned on. Suppose a developer pushes a commit, and PR Steward adds its own before Code Review has finished with the developer's: that push can start a review. The same can happen if a review of the pull request was waiting in the queue or running when PR Steward pushed. These are examples, not a full list, of reviews that **Skip reviews of Steward's own pushes** doesn't prevent.